Least-privilege access on the Claude Platform can be set up through fine-grained scopes on federation rules, the rules that tie an external identity to a service account. Organization management can also be done without static keys, because the Admin API is compatible with the same mechanism. Both capabilities belong to Workload Identity Federation (WIF), which Anthropic made generally available on June 17, 2026.